**Q: Our analysts use Claude for literature reviews and market summaries, and we've always run `high` effort. Is that money well spent?**

It may not be. Effort, set through `output_config.effort` on models that expose it, scales how much thinking and tool calling Claude does. In Anthropic's published runs on research and knowledge work, accuracy barely moved across levels. `medium` matched the accuracy of `high` for noticeably less, and `high` bought nothing measurable over `medium`. Dropping to `low` cost a few points and took a third to a half off the cost per task. Lower effort is also faster.

These results are directional, and the curve differs by workload and by model. Run your own sample requests at each level the model accepts, and compare cost per completed task before you change the production setting.